**Q: Our company runs Claude on Microsoft Foundry in one team and Google Cloud in another. Do both teams lose a model on the same day?**

That depends on which Google Cloud offering the second team uses. Anthropic's published deprecation and retirement statuses and dates cover four platforms: the Claude API, Claude Platform on AWS, Claude Models on Google Cloud (Anthropic managed) and Microsoft Foundry. Your Foundry team follows those dates, and so does a team on the Anthropic-managed Google Cloud offering. Claude Models on Google Cloud (Google managed) sets its own schedule, as does Amazon Bedrock, so a team there may see different dates. AWS has a similar split: Claude Platform on AWS follows Anthropic's dates, and Amazon Bedrock does not.